**Quick check: the timestamps on `anthropic_beta_rbac_group` are RFC 3339 strings and not numbers, right?**

Right. The Anthropic Terraform provider's `anthropic_beta_rbac_group` data source has two timestamp attributes, and both are Strings in RFC 3339 format, a standard for writing dates and times as text. `created_at` gives the time when the RBAC (role-based access control) Group was created, and `updated_at` gives the time when it was last updated. Both attributes are read-only, so they are values you read from the data source and not arguments you can set in your configuration.